**Q: If I hook my bank up through Belvo MCP, could I tell Claude to pay a bill or transfer funds for me?**

No. Belvo's listing in the Claude marketplace says under "Secure access" that Belvo "reads your data and can refresh your connections, but never moves money or changes your accounts." By Belvo's description, then, the connector does two things with the sources you link: it reads the data, and it can refresh the connections. Paying a bill or making a transfer would mean moving money, which Belvo says it never does. You can ask Claude questions about your money through the connector, but payments and account changes have to happen elsewhere.